Converting a Claude API image block from a link to inline bytes adds one piece of information that the link version never had: the image format. A URL source in TypeScript is complete with `type: "url"` and `url`. Once the source becomes `type: "base64"`, it holds the encoded bytes in `data` and states the format beside them, for example `"image/png"` when the file is a PNG. The field that holds this format value is `media_type`.